ZDR, short for zero data retention, does not cover Claude Managed Agents (beta) in general. The product is not eligible, and one exception exists: self-hosted Managed Agents under Legacy ZDR. A session, the context in which Claude uses its tools to do a task, is a stateful resource. Its transcript persists, and it is kept until you delete it.